**What is session `metadata` good for in a self-hosted setup?**

*C# developer. My session object has a `Metadata` property that I've been leaving empty. Does it matter for Claude Managed Agents self-hosted sandboxes?*

It matters once a session needs its own input files. `Metadata` in C# and Go is the field that the API calls `metadata`, and in Claude Managed Agents (beta) it is where you record which files a session needs. Store references there, for example an S3 path to a dataset or the commit SHA of the code to work on.

Setting the field doesn't deliver any files, since Anthropic doesn't mount files or repositories into self-hosted sandboxes. Your spawn script or `--on-work` handler (the code that launches the sandbox) retrieves the session, reads the references, and stages the files into the working directory before any tool runs.